**Q: Is Claude Cowork just a smarter version of the chatbot? I keep seeing the name and can't work out what it is.**

No. Cowork is a mode of Claude inside the Claude desktop app, and in that mode Claude works on tasks alongside you. Treat it as a different way of working with Claude, not as an upgraded chatbot. Anthropic's introductory video bills it as "Claude Code for the rest of your work," a nod to Claude Code, the tool developers use to build software with Claude. In practice, you describe a piece of work, and Claude plans it, carries out the steps with your files and connected apps, and hands back a finished result.